The Migma plugin for Claude connects to Klaviyo, Mailchimp and HubSpot. A user already on one of those platforms can link it and bring over recent emails and the audience. Migma learns from the emails that already work for that user and creates new ones in the same style, for the same people. HTML emails from anywhere else can be imported as well.